Memory came to chats outside projects in Claude Desktop v20.3155.1 (2026-12-24) for third-party (3P) deployments, including chats begun earlier, with Claude for Government as the exception. Each person can turn memory off in Settings, or for a new chat in that chat's + menu. Administrators have two ways to turn memory outside Code off for everyone: the Memory switch in Setup, or `mcp__memory` added to `disabledBuiltinTools`.